**Some of our services are pinned to older model IDs and others track the newest. Which IDs support tool search?**

Support for the tool search tool, Claude's on-demand tool discovery feature, spans both groups. Recent supported models include:

- `claude-fable-5-2`
- `claude-mythos-5-2`
- `claude-opus-5-6`
- `claude-sonnet-5-6`
- `claude-haiku-5-5`

Earlier supported models include:

- `claude-opus-4-8`
- `claude-sonnet-4-6`
- `claude-opus-4-5-20251101`
- `claude-haiku-4-5-20251001`

These lists aren't exhaustive; `claude-opus-5-5`, `claude-sonnet-5` and `claude-opus-4-7`, among others, are supported too. The regex variant (`tool_search_tool_regex_20251119`) and the BM25 variant (`tool_search_tool_bm25_20251119`) are both available on Claude 4.5 and later models.